**Claude Code status line scripts carried over to Claude Desktop on 3P**

Claude Code's status line always sends `cost`, among many other fields. The status line in Claude Desktop on third-party (3P) sends only the session ID, model, and cost fields shown below, and `cost` can be missing. Before reusing a Claude Code script, check whether it reads other fields or falls back to 0 when `cost` is absent. Claude Desktop's sum can also differ from Claude Code's total, for example after `/clear`.

```json
{"session_id":"local_1f0c2a9e-7b3d-4c58-9a16-5e2d8b40c7f3","model":{"id":"claude-sonnet-5","display_name":"Claude Sonnet 5"},"cost":{"total_cost_usd":1.24}}
```